**Q: Finance wants a view of each person's spending cap in Claude Enterprise, but they shouldn't be able to change anything. Possible?**

Yes. Create an Enterprise Admin API key with `read:spend_limits` and leave off the write scope. Through the Spend Limits API, that read scope returns the spend limit that applies to each member and shows the increase requests members have made. Changes require `write:spend_limits`, which sets or clears per-user spend limits and approves or denies increase requests. The read-only audit scope `read:org_audit` is no substitute here, because it doesn't cover the Spend Limits API. The primary owner has to select the spend limit scopes, since organization owners can pick only Compliance API scopes.